**Technical debt by industry: a comparison from Anthropic's Code Modernization Playbook**

Anthropic's Code Modernization Playbook names four industries when it discusses technical debt. For some it cites a Protiviti survey, and for others it describes a concrete task that legacy systems obstruct.

| Industry | Share citing technical debt as a blocker to new feature development (Protiviti) | Effect described by the playbook |
|---|---|---|
| Biotechnology | 82% | None given |
| Financial services | 78% | Struggles to implement real-time fraud detection on batch-processing systems |
| Healthcare | None given | Providers cannot meet interoperability mandates with siloed databases |
| Retail | None given | Faces customer data protection requirements that legacy architectures were never designed to support |

Financial services is the only industry with both a survey figure and an example. In each example, the playbook sets a present-day demand against an older design: real-time detection against batch processing, interoperability against silos, and data protection rules against architectures built without them in mind.

The playbook also raises a security problem for legacy systems in general, without tying it to one industry. Vendors have moved on to newer technologies and no longer supply patches or updates, so vulnerabilities accumulate. Any vulnerability that stays unpatched offers malicious actors a potential way in. Monitoring and security controls, which modern architectures include by default, are often absent from these systems.